**Questions developers ask about `agent_with_overrides` in Claude Managed Agents**

Claude Managed Agents is in beta (beta header `managed-agents-2026-04-01`). A session is one instance of an agent inside an environment, and an agent is a versioned resource that defines the model, system prompt, tools and MCP servers.

*What can I put in the `agent` parameter when I create a session?*
It takes one of three things. A plain agent ID string gives the session the latest agent version. An object with `type: "agent"` pins a specific version. An object with `type: "agent_with_overrides"` starts from the agent and changes parts of its configuration.

*When is the overrides object the right pick?*
Choose it when the change is meant for a single session, such as testing another model or handing the agent one more tool, and you don't want to version the agent for it.

*Will my teammates' sessions notice?*
They won't. The override belongs to the session being created. The agent resource stays as it was, no new agent version appears, and every other session that points at the same agent is unaffected.

*How do I see what the session really runs with?*
Read the `agent` object in the create response. It shows the configuration after the overrides have been applied.

*Does the session lose its link to the original agent?*
No. The `id` and `version` on that response object continue to name the agent and version underneath the overrides, so the session can be traced to its base agent.

*Can I override on top of an older version?*
Yes. The overrides object carries the agent's `id` and accepts an optional `version`. Leave `version` out and the overrides apply to the latest version.